A subtitle-translation service used to steer its output by ending each request with a partly written assistant turn. Now its engineer replays those captured requests against Claude Fable 5.2 with `drop_block_probe.py`, the probe script that measures preserved-thinking breaks (places where edited history invalidates a `thinking` block). Many requests are missing from the results, and the engineer wonders whether they passed.

They were never checked. That trailing assistant turn is a prefill, and Claude Fable 5.2 rejects a prefill as the last message with a 400 before the preserved-thinking check runs. The probe converts some older request shapes, but it leaves a prefill alone. The resulting 400 shows up in the probe's "not evaluated" line, which is where the engineer should look. The prefill has to be converted before those conversations can be measured.